In a recipe organizer, users sometimes paste a link and ask Claude to pull in the page. To keep requests lean, the developer offers page retrieval only on turns that contain a URL. Cache hits vanish whenever a link turn follows an ordinary one.

Page retrieval here is the Claude API's web fetch tool, and turning it on or off between requests invalidates two prompt caches: system and messages. Toggling web search has the same effect. The prompt cache stores the processed beginning of a request in the order `tools`, `system`, `messages`, so this switch costs both the cached system prompt and the cached conversation history.

The developer should decide at the start of a conversation whether web fetch is available, then leave that setting unchanged on every following request, including turns without a link.